At a vocational college, Ibrahim is starting a course-registration application from scratch. A department has many courses, students take many courses, and each course has many students. He has to turn that sketch into classes that get stored in the database, and he has not yet chosen between EF Core and XPO.

For a project on DevExpress XAF (eXpressApp Framework), the Dx Xaf plugin in the Claude marketplace offers `devexpress-xaf-business-model`. The skill designs XAF business model classes with either EF Core or XPO, so it applies whichever Ibrahim picks. It is used when creating persistent classes, when defining entity relationships, and when applying data annotations.

Three relationship kinds are named in its description: one-to-many, many-to-many, and aggregated. Ibrahim's department-to-course link is one-to-many, and his student-to-course link is many-to-many.